DoorDash co-founder Andy Fang set his team a challenge that he described to Boris Cherny on "Office Hours with Boris Cherny": "try to get projects done in 3 to 5x less time." At the time of the conversation, DoorDash was handpicking a couple of teams to dive deep on that charter and see what they came up with. Fang framed it as a blameless stretch goal, intended to maximize effort and also what the company learned about friction and hurdles.